Server scripts at a furniture retailer call Claude Fable 5.2 without trouble, using Developer API keys under legacy zero data retention (Legacy ZDR). The team assumes that its upcoming keyless iPad showroom app will work the same way.

It won't. The app authenticates with App Attest, the method for iOS and macOS apps that call the Claude API directly, used through the beta Claude for Foundation Models Swift package (OS 27 betas). In an organization with Legacy ZDR, such an app's requests to Covered Models return a 400 error, even if the Developer API keys can call them. Covered Models, such as Claude Fable 5.2 and Claude Opus 5.6, require 30-day data retention.

Enabling 30-day retention for the app's workspace allows the requests. The setting also covers that workspace's Developer API key requests, so any scripts using its keys fall under it too.